A chief executive with a sales background has never written code. She asks whether she can delegate her company's AI shift to the technical staff or has to get her own hands dirty.

Canto CEO Wain Kellum answers in Anthropic's customer story on Canto: "to lead in today's world, you have to become a builder yourself." In his view, transformation only happens if the CEO leads from the front.

Kellum is a non-engineer. He started with a simple app, then decided he wanted a version on the Apple App Store with Apple Health integration, which became its own project. It pushed him to use Claude Design, Claude Code, and a browser sidebar for the web server, the database server, and the Apple developer tasks. He said the effort gave him firsthand experience of the new interface for how work gets done and let him see the gap on his own team clearly.